Ceviche MCP offers Claude only read-only tools. Through this plugin, which connects Claude to a team's books in the Ceviche finance operations platform for venture funds and fund administrators, Claude cannot create, change, approve or pay anything. It can tell a user which bills are waiting on approval, for example, but it cannot approve them.